Claude Fable 5.1 and Claude Mythos 5.1 charge $10 USD per million input tokens and $50 USD per million output tokens. Their 5.2 counterparts are cheaper on both: Claude Fable 5.2 and Claude Mythos 5.2 charge $8 for input and $40 for output. The cache read multiplier is unchanged across these four models. Cache reads, which include hits and refreshes, cost 0.025 times the base input price.